The LSEG Financial Analytics Plugin's `/macro-rates` command runs in seven steps. Claude gathers input, pulls macro indicators, gets the yield curve, decomposes real rates, analyzes swap spreads, adds historical yield context, and finally synthesizes the dashboard. Steps two through six each call one LSEG tool, in this order: `qa_macroeconomic`, `interest_rate_curve`, `inflation_curve`, `ir_swap` and `tscc_historical_pricing_summaries`. The plugin is partner-built and lives in Anthropic's anthropics/financial-services repository.